Medicare Advantage, Commercial and Medicaid MCOs are the three types of health insurance payer organization that receive a purpose-built tool in Anthropic's anthropics/healthcare repository on GitHub. That tool is `prior-auth-review-skill`, a Claude Code skill for prior authorization review. Its intended users are the payers who evaluate incoming requests from healthcare providers and sign off on the proposed decisions.